A gas market analyst hears that several liquefied natural gas carriers have changed destination mid-voyage. She wants to check those diversions, see which ports ships have called at, and look at the wider flows and trades behind the move.

The Kpler MCP connector for Claude lists cargo and trade tools for this kind of work:

```
kpler_get_cargo_fleet_metrics
kpler_get_fleet_metrics_vessels
kpler_get_flows
kpler_get_lng_diversions
kpler_get_port_calls_v1
kpler_get_trades
```

By name, `kpler_get_lng_diversions` addresses her first question, `kpler_get_port_calls_v1` the second, and `kpler_get_flows` with `kpler_get_trades` the third. The two fleet metrics tools, `kpler_get_cargo_fleet_metrics` and `kpler_get_fleet_metrics_vessels`, round out the group. Access is read-only, and she asks in plain English.